A `path` like `/opt/claude-seed/cache/your-marketplace/code-formatter/1.0.0` shows that Claude Code loaded a plugin from its seed, the plugins directory pre-populated at build time. The value appears in the `plugins` list of the `init` event when `claude -p` runs in the image with `--output-format stream-json --verbose`. Seeded plugins start out not enabled, so each one to be loaded needs an entry in managed settings or the repository's `.claude/settings.json`, under `enabledPlugins`:

```json
{ "enabledPlugins": { "code-formatter@your-marketplace": true } }
```